Some managed devices switch back to the Enterprise Admin Console by themselves the first time they launch Claude Desktop 2.37337.0 or later. These are devices that used the console before their managed profile arrived, where the user has never signed out of the app in the meantime. No prompt or fresh sign-in is involved, and an expired stored sign-in doesn't stop it. Setting `forceLoginOrgUUID` blocks the switch only toward organizations that it doesn't name. To prevent the switch, put `disableDeploymentModeChooser` in the profile ahead of the update.